The owner of a twelve-person architecture studio, Luis, has never changed any sharing controls in his company's Claude account. An employee mentions wanting to make her homemade skill available to the whole studio, and Luis asks himself what happens if he leaves everything untouched.

The studio is on the Claude Team plan, and Anthropic's claude.com changelog says that publishing skills and plugins to the organization's library is Open by default on that plan. The library is where a published skill or plugin can be found and used by everyone in the organization. Since Luis has changed nothing, Open is the setting that applies to his employee. If he prefers something else, owners can choose Requires review or Off in admin settings on claude.ai, and Requires review sends requests to one queue.